The EasyGerber plugin for Claude, an AI tool for printed circuit board design, layout, and routing, is made up of two components. One is a connector named Easygerber, which connects to www.easygerber.com. The other is named easygerber, in lowercase, and is for working with EasyGerber circuit boards. Both appear under "What's included" on the plugin's Claude marketplace listing.